`/regulatory-legal:gaps` and `/regulatory-legal:comments` are the two tracker skills in regulatory-legal, a plugin in Anthropic's claude-for-legal repository. `/regulatory-legal:gaps` opens the tracker of gaps that have been flagged and not yet closed. `/regulatory-legal:comments` reviews open NPRM (notice of proposed rulemaking) comment periods, logs decisions and tracks deadlines. Both load gap-surfacer, a reference skill that holds the shared gap- and comment-tracker framework.